# Design note: error messages for an internal tagging form

Our form lets team leads set project tags (beta, header `ce-project-tags-2026-10-09`) through a backend that calls the Claude Admin API. This note maps `400` error codes to the text that the form shows. Tag keys come in two kinds: those limited to values on a list, and those that take any value.

| `error_code` | Message shown |
| --- | --- |
| `unknown_tag_key` | This name isn't one of our organization's tag keys. |
| `tag_key_archived` | This tag key is archived. |
| `invalid_tag_value` | This value breaks the rules for values. Enter one that follows them. |
| `tag_value_not_on_list` | This value isn't active on the list. Add it, or ask an owner to restore it if it's archived. |
| `too_many_listed_tag_values` | The list has reached its limit on active values. An owner can archive some in claude.ai. |
| `tag_value_archived` | This key takes any value, but this one is archived. Pick another. |

**Avoiding `unknown_tag_key`.** The form builds its fields by listing the tag keys and submits each `key` exactly as returned.

**Avoiding `tag_key_not_list`.** Any-value keys get a text box with no "add to list" button, since the API neither lists their values nor accepts additions. The value is set straight on the project.

**Placing the message.** These errors don't identify the offending tag, so a failed multi-tag submission can't be tied to a field. The backend can find the culprit by sending the tags one by one. The cost is that each accepted request is applied, leaving some tags saved and others not. The form therefore marks every field as saved or rejected afterward.